# Code review: flushing queued output for a Claude API async tool call

This review covers a tool loop that uses async tools on the Claude API, on a model that supports them. A test job was first answered with a running result (`"status": "running"`), and later output goes out as late results, which are `tool_result` blocks that reuse the call's `tool_use_id`. After Claude ended its turn, the loop appended this history:

```json
[
  { "role": "user", "content": [
    { "type": "text", "text": "Any news?" },
    { "type": "tool_result", "tool_use_id": "toolu_01", "content": "Unit tests done.", "status": "running" }
  ] },
  { "role": "user", "content": [
    { "type": "tool_result", "tool_use_id": "toolu_01", "content": "227 passed, 1 failed: test_login" }
  ] }
]
```

**Comment 1: the split accomplishes nothing.** The API merges consecutive `user` messages, so these two results for `toolu_01` aren't separated. Only a response from Claude can stand between two results for one call. For the same reason, output that becomes ready during an in-flight request belongs in the message that follows that request's response.

**Comment 2: combine the outputs.** A message holds one result per call. Join the pending late outputs into one block, separate text with a line break, and use the newest output's `status`. The newest here is final, so the block needs no `status`. The call's first running result is excluded from this joining: never fold a late output into it.

**Comment 3: the text is misplaced.** Every `tool_result` block goes ahead of text. Order among the result blocks themselves is free.

```json
{ "role": "user", "content": [
  { "type": "tool_result", "tool_use_id": "toolu_01", "content": "Unit tests done.\n227 passed, 1 failed: test_login" },
  { "type": "text", "text": "Any news?" }
] }
```

**Comment 4: close the queue.** This block is the final result, so nothing further may be sent for `toolu_01`. Discard any log lines that the job emits afterward.